**What the Claude Code and Codex prompt injection numbers leave out**

The underlying model, and not a deployment's full set of safeguards, is what Anthropic says its commissioned prompt injection comparison of Claude Code and Codex measures. The reason lies in the setup. Neither Anthropic's nor OpenAI's Chrome extension had its built-in safeguards tested. Both products instead reached the browser through the same set of MCP tools, which thinly wrap common Chrome APIs (`navigate` is one example). That shared integration was built by the evaluator, Trajectory Labs, PBC.